# Worked example: extracting findings from a long paper with web fetch

A developer wants the key findings of an online research paper and would rather not spend tokens on the whole text. Claude's web fetch tool, which retrieves webpages and PDFs on the server side, handles this in one Messages API call from the Python SDK.

```python
import anthropic

client = anthropic.Anthropic()

response = client.messages.create(
    model="claude-opus-5-6",
    max_tokens=4096,
    messages=[
        {
            "role": "user",
            "content": "Fetch the content at https://example.com/research-paper and extract the key findings.",
        }
    ],
    tools=[{"type": "web_fetch_20260318", "name": "web_fetch"}],
)
print(response)
```

**Why a fetch happens.** The user message contains a URL, so the request points `claude-opus-5-6` at a specific document. A URL from a previous tool result can play the same role.

**Why this version.** Starting with `web_fetch_20260209`, the tool supports dynamic filtering: Claude can write and execute code that sifts the fetched content before any of it is loaded into context. The feature is available on Claude 4.6 and later models and Claude Mythos Preview. Isolating certain sections of a lengthy document is one of its main uses. The others are filtering PDFs for relevant information, handling structured webpage data and cutting token costs on large documents.

**Why `tools` has a single entry.** Filtering depends on the code execution tool, but the API enables that automatically, and the developer does not declare it.

**Variation.** For basic fetching with no filtering and a ceiling of five fetches in the turn, pass `tools=[{"type": "web_fetch_20250910", "name": "web_fetch", "max_uses": 5}]`. On Microsoft Foundry deployments hosted on Azure, that basic version is the only one supported.